Step 4 of the clinical-trial-protocol skill in Anthropic's anthropics/life-sciences repository has two prerequisite errors. One appears when the `step_3_status` field shows that Step 3 is not completed. The other appears when required protocol files from earlier phases are missing:

```
Error: Required protocol section files not found.
Expected:
  - waypoints/02_protocol_foundation.md (Phase 2 output)
  - waypoints/03_protocol_intervention.md (Phase 3 output)

Please ensure Phases 2 and 3 are completed before proceeding to Phase 4.
```